**Q: We keep patched libraries in a folder called `external`, and I'd like review rules there. I figured only `node_modules` and `vendor` would be treated as third-party. Am I safe?**

No, `external` is on the list as well. Claude Code's Code Review skips a `REVIEW.md` in or below any subdirectory with one of these third-party code names: `vendor`, `third_party`, `third-party`, `thirdparty`, `node_modules`, `bower_components`, `external`, `extern`, `deps`, `godeps`, `pods`, `carthage`, `site-packages` and `contrib`.

Each one matches a whole subdirectory name at any depth, ignoring case, so `External` and `Pods` match too. Put the checks for your patched libraries in the root `REVIEW.md`, or in a parent subdirectory's `REVIEW.md` that Code Review reads.